A few quick rounds of questions are what an operations lead receives after telling Claude to learn where her nonprofit keeps everything. The questioning is brief and comes in more than one round, and it happens before Claude saves its map of the organization to memory. This exchange appears in Claude Academy's tutorial for nonprofits, titled "Claude for nonprofits in action: getting started."